Showing Claude's answer in a terminal while it is being generated means writing out each fragment of text at the moment it is received. A program built on the Claude API Rust SDK prints the fragment with `print!("{text}")` and follows it with `std::io::stdout().flush()?`, with `use std::io::Write;` imported at the top. Here `stream` is the result of awaiting a `create_stream(params)` request.

```rust
use std::io::Write;

while let Some(event) = stream.try_next().await? {
    if let Some(text) = event.text_delta() {
        print!("{text}");
        std::io::stdout().flush()?;
    }
}
```